Concert tickets are sold through a PHP site, and seat holds are handled by a separate Rust service. The two developers who maintain them both plan to call an assistant that writes and runs scripts, and each assumed a single package would cover the setup.

Their target is Claude Managed Agents, a beta feature used through the Anthropic SDK. In these two languages the install step includes a second package beside the SDK.

On the PHP side, Composer installs the Anthropic PHP SDK and Guzzle in one command, with Guzzle constrained to `^7`:

```bash
composer require "anthropic-ai/sdk" "guzzlehttp/guzzle:^7"
```

On the Rust side, Cargo adds the `anthropic` crate first and then `tokio`, with its `macros` and `rt-multi-thread` features switched on:

```bash
cargo add anthropic
cargo add tokio --features macros,rt-multi-thread
```

The PHP package name is `anthropic-ai/sdk`, whereas the Rust crate is simply `anthropic`.